An escalated wave in `/math-proof:siege` (math-proof plugin), meaning a round's queries under the Escalation rule, may send at most TWO queries somewhere other than the missing statement, the one unproved step in the chain to the goal. Those queries may go to routes the main line does not descend from, which the summary lists as 'set aside, not refuted'. No more than one of them may instead check a PROVED step that the chain rests on and that no separate query has yet checked.